**Changing a Zoom whiteboard's metadata**

When a Zoom whiteboard's metadata needs updating, the Zoom Whiteboard MCP server offers a tool for that purpose. The guide in the partner-built Zoom plugin for Claude, part of Anthropic's knowledge-work-plugins repository, asks developers to validate the tool's request schema, the form of input it accepts, before they use it. In the plugin's eight-tool catalog, that tool is called `update_a_whiteboard_metadata`.